**Get Compliance Settings (Claude API)**

Get Compliance Settings is the Claude API operation that retrieves your organization's Compliance Settings. It uses the HTTP method GET and the path `/v1/organizations/compliance_settings`:

```
GET /v1/organizations/compliance_settings
```

Its counterpart, Update Compliance Settings, changes those settings and is reached at the same path with POST. GET is therefore the method for reading an organization's Compliance Settings.